The staff at a job-training charity can list their inputs, activities and outcomes from memory. When a new hire asks why a twelve-week course should lead to lasting employment, though, three colleagues give three different answers. The team knows what it does and has never drawn why it works.

An interactive theory-of-change diagram drawn by Claude in chat suits exactly this team. A theory of change is the causal chain from a program's inputs to its impact. The boxes in such a logic model are usually easy to fill in. The harder part is the arrows, because each rests on assumptions that rarely get written down. The team describes the course, asks Claude where the weak links are, and clicks through the arrows. Doing so is often the first time those assumptions get stated plainly.